**If nothing new has happened in a Claude Managed Agents session, how long will `GET /v1/sessions/{id}/events` hold my request open?**

It won't hold it at all. That endpoint is an ordinary paginated GET, not a long-poll, so it responds immediately instead of waiting for new events. It takes two query parameters, `page` and `limit`, and `limit` defaults to 1000.

A request that hangs after the headers arrive is therefore abnormal. The likely causes are calling `GET /v1/sessions/{id}/events/stream` by mistake, which is the long-lived streaming endpoint, or a stall on the server side. Check the URL first. If it is the paginated one, report the hang and don't treat it as a problem with your client configuration.